Gabriel reviews pull requests from outside contributors by opening their repositories in VS Code without trusting the folder. He worried that a cloned project could ship configuration that quietly switched off his own safety scripts.

Claude Code 2.1.323 closed that route in two environments. In VS Code sessions in an untrusted folder, and on self-hosted runners started with the flag below, the repository's settings can no longer disable the user's hooks or turn plugins on or off.

```
--trust-workspace false
```

Hooks are the scripts a user attaches to Claude Code events, and plugins are installed extensions. For Gabriel, this means an untrusted repository's settings file cannot turn his hooks off and cannot change which plugins are enabled. A colleague running a self-hosted runner under that flag gets the same protection.